The base URL of a request on Claude Models on Google Cloud (Anthropic managed) is where the request names its workspace. Permissions sit one level higher: identity and access management (IAM) roles are granted on the Google Cloud project, so each role applies to every workspace in that project. Workspaces within the project keep resources apart, but they place no limit on who can read, use, or manage those resources.